**Omitted settings in Claude Tag Terraform resources**

The `anthropic_beta_claude_tag_slack_channel` and `anthropic_beta_claude_tag_slack_workspace` resources in Anthropic's Terraform provider each declare the complete settings of one Slack channel or workspace. Terraform clears whatever setting you leave out, with one exception: a channel's reply mode is not cleared. Once a setting is cleared, an inherited value applies, for example the workspace's value inside a channel. These resources call the Claude Tag API, which is in beta and available to Claude Enterprise organizations only.